**The resuming `user` message in an async tool conversation**

The resuming message is the `user` message that restarts a Claude API conversation after `end_turn` left async tool calls running. It carries the late results, meaning `tool_result` blocks for calls first answered as `running`. A late result may be all that the message contains, unless Claude's turn-ending response was empty, which has its own handling. Claude can respond by calling tools or by ending the turn once more. The message has the `user` role, but it doesn't count as the user's approval of a risky call.